A document stored in the Files API has an ID such as `"file_011CNha8iCJcU1wXNR6q4V8w"`. To let the model attach that document during a `file_upload` call of the Anthropic Python SDK's browser toolset (`browser_toolset_20260801`), list the ID in the `upload_document_ids` parameter of `BetaLocalFilePolicy`. In the code, `MyBrowser` is your driver class, which has to implement `file_upload`, and `confirm` is the approval callback that enabling uploads requires.

```py
from anthropic.tools.browser import BetaLocalFilePolicy

browser = MyBrowser(
    backend,
    configs={"file_upload": {"enabled": True}},
    confirm=confirm,
    file_policy=BetaLocalFilePolicy(
        upload_roots=["/task/uploads"],
        upload_document_ids=["file_011CNha8iCJcU1wXNR6q4V8w"],
        download_dir="/task/downloads",
    ),
)
```